At a machinery dealer, technicians help customers from afar and sometimes ask to steer a customer's camera or operate a shared screen. Elena, who writes the dealer's Windows support app, must handle both the requests and their outcomes.

`IZoomVideoSDKDelegate`, the C++ event interface of the Zoom Video SDK for Windows, has two camera control callbacks and three remote control callbacks. In the Windows API reference of the Zoom plugin in Anthropic's knowledge-work-plugins repository, an incoming camera request arrives at `onCameraControlRequestReceived` with an `IZoomVideoSDKCameraControlRequestHandler*`, and `onCameraControlRequestResult` reports `isApproved`. An incoming remote control request arrives at `onRemoteControlRequestReceived` with an `IZoomVideoSDKRemoteControlRequestHandler*`. `onRemoteControlStatus` passes a status, and `onRemoteControlServiceInstallResult` passes `bSuccess`.

```cpp
virtual void onCameraControlRequestResult(IZoomVideoSDKUser* pUser, bool isApproved) = 0;
virtual void onCameraControlRequestReceived(IZoomVideoSDKUser* pUser,
                                           ZoomVideoSDKCameraControlRequestType requestType,
                                           IZoomVideoSDKCameraControlRequestHandler* handler) = 0;
virtual void onRemoteControlStatus(IZoomVideoSDKUser* pUser,
                                  IZoomVideoSDKShareAction* pShareAction,
                                  ZoomVideoSDKRemoteControlStatus status) = 0;
virtual void onRemoteControlRequestReceived(IZoomVideoSDKUser* pUser,
                                           IZoomVideoSDKShareAction* pShareAction,
                                           IZoomVideoSDKRemoteControlRequestHandler* handler) = 0;
virtual void onRemoteControlServiceInstallResult(bool bSuccess) = 0;
```